# Decision guide: device preparation for each Amazon Bedrock credential in Claude Desktop on 3P

Claude Desktop on 3P is Claude Desktop deployed against a third-party inference provider, here Amazon Bedrock. Administrators push its settings in a managed configuration. The authentication approaches differ in how much work each device needs.

**Bearer token.** Devices need no preparation. Generate an API key in the Amazon Bedrock console and put it in the managed configuration. The IAM principal behind the key must be allowed the `bedrock:CallWithBearerToken` action. Otherwise the key exists but requests return an authorization error.

**In-app AWS sign-in.** Devices need no preparation here either. Distribute the four `inferenceBedrockSso*` keys in the managed configuration. Users sign in against your organization's AWS IAM Identity Center instance, and there is no client ID to create or distribute, because the app registers an OIDC client dynamically at runtime.

**Named profile.** Each device needs AWS CLI v2 and a profile defined in `~/.aws/config` (macOS and Linux) or `%USERPROFILE%\.aws\config` (Windows). Set `inferenceBedrockProfile` to the profile's name. Pushing the config file with device-management tooling spares users from running `aws configure sso`.

**Identity provider sign-in.** Choose this when a proxy in front of Amazon Bedrock validates tokens from an OpenID Connect provider such as Microsoft Entra ID or Okta. It requires Claude Desktop 2.7032.0 or later. Users sign in with the provider, the app sends each user's token as `Authorization: Bearer` on every inference request to `inferenceBedrockBaseUrl`, and the proxy calls Amazon Bedrock with its own AWS credentials.

The proxy decides whether that last option is available. Amazon Bedrock endpoints, VPC endpoints included, reject identity-provider tokens, so `inferenceBedrockBaseUrl` must name your proxy. An organization with no proxy uses in-app AWS sign-in instead.